# A conversation about an overnight schema migration with Claude Fable 5.2

Two engineers are preparing an agent, built on the Claude API with Claude Fable 5.2, to migrate a database schema overnight.

**Rina:** Do we pick one effort level for the whole job? That's the setting for how much the model thinks and how long each turn takes.

**Tomas:** We can mix them. I'd spend the afternoon planning with the model at `medium`, which suits interactive work, then raise it before we leave. Long unattended runs fit `high`. Turns get noticeably slower there, but nobody will be watching.

**Rina:** Why not stay at `medium` all night?

**Tomas:** We could if our evals hold, with one addition. Claude Fable 5.2 is likelier to stop early at lower effort, so agentic work at `low` or `medium` needs system prompt text telling it to finish the whole task.

**Rina:** Does switching levels throw away our prompt cache?

**Tomas:** Per-message effort keeps it. It's in beta, behind the `mid-conversation-output-config-2026-07-01` header, and once we change the level it stays until we change it again. On a platform without that feature, we'd set a new top-level `effort` on the next request, and that can invalidate the cached messages.

**Rina:** Suppose I think of a new rule halfway through, like leaving the audit table for last.

**Tomas:** Write it in the newest turn, or append a system message if mid-conversation system messages are available. Don't edit `system` on the stored conversation. That can fail the prefix check, which returns a 400 error on this model.